Fatima runs internal tooling at a publishing house. She needs a Go command that shows all the add-on catalogs in her Anthropic organization, opens one by its ID and saves a change to it.

Three beta methods on `client.Beta.Organization.PluginMarketplaces` in the Anthropic Go SDK (anthropic-sdk-go) cover these steps for plugin marketplaces. `List` calls GET /v1/organizations/plugin_marketplaces and returns `*pagination.PageCursor[anthropic.BetaPluginMarketplace]`, a page of marketplace objects. `Get` sends GET and `Update` sends POST to /v1/organizations/plugin_marketplaces/{marketplace_id}, and each returns `*anthropic.BetaPluginMarketplace`.

```go
// listParams is an anthropic.BetaOrganizationPluginMarketplaceListParams
page, err := client.Beta.Organization.PluginMarketplaces.List(ctx, listParams)

// getParams is an anthropic.BetaOrganizationPluginMarketplaceGetParams
m, err := client.Beta.Organization.PluginMarketplaces.Get(ctx, marketplaceID, getParams)

// updateParams is an anthropic.BetaOrganizationPluginMarketplaceUpdateParams
m, err = client.Beta.Organization.PluginMarketplaces.Update(ctx, marketplaceID, updateParams)
```

Only `Get` and `Update` take the marketplace ID string.